The digest rule for upgrading an MCP tunnel in Claude Enterprise allows two kinds of image digest: one that you verified, or one that you built for this release. With Helm, the rule is enforced by reading `rendered.yaml`, the output of `helm template`, and continuing only if each `image` in it has such a digest. With Docker Compose, it covers the images set in `.env`, and there is an extra reason to follow it: the daily renewal also runs the image in `PROXY_IMAGE`.